A charity's grant-writing plugin has a skill file at its root, where the author declared commands, an MCP server, and hooks. After uploading, she finds the commands and the server in the plugin's manifest but no hooks, and suspects that part of the upload was lost.

This is the expected result in the Plugins API for Claude Enterprise organizations. The manifest is the plugin's description file, `.claude-plugin/plugin.json`, which every upload must contain. A top-level `SKILL.md` adds to it if its frontmatter declares plugin components under a manifest key, such as `commands` or `mcpServers`. The server then merges those keys into the manifest. The exception is `hooks`, which stay with the skill.

Wherever both files set a value, `plugin.json` wins. If she later defines `commands` in `plugin.json` as well, that definition is the one the manifest keeps.